Claude Opus 5.6, the model in Anthropic's legal summarization example, adapts to different summarization styles according to what the prompt asks for. Anthropic names three things that can be adjusted by editing the prompt's details: how verbose the summary is, how much technical terminology it contains, and whether it treats the document at a higher or lower level. Each of the three can be moved in either direction.